**Q: Our system is on-prem and unreachable from outside the firewall. Presumably the Claude for Manufacturing custom-connector skill designs a VPN route in?**

Not unless the customer has agreed to one. For an on-prem system behind a firewall with no external reachability, the skill sends the work to Tier 7 of its access ladder, a scheduled export, and tells Claude: "Don't design around a VPN the customer hasn't agreed to." A separate edge case covers genuinely undocumented homegrown software, which goes to Tier 4 (a read-only database view) or Tier 7. For such software, the skill says to expect the customer's own developer to be the only reliable source of truth.